If the changelog or reference links for the Zoom Meeting SDK for Unreal appear inconsistent, a developer needs something else to rely on. The partner-built Zoom plugin in Anthropic's knowledge-work-plugins GitHub repository points to three things for that case: how the SDK behaves at runtime, wrapper docs that have been validated, and a controlled test matrix. Its Unreal troubleshooting guide calls this problem area "Packaging contradictions".